**Is there a way to compare hotel prices inside Claude, or do I have to do that in a separate tab?**

There is a way. The Claude marketplace on claude.com has a listing called Trivago, with an "Add to Claude" option on its page. Trivago uses trivago's metasearch to find hotels and to compare prices from multiple providers, so a comparison is not limited to one seller's rates. The listing describes its purpose in one line: "Use trivago's powerful metasearch to find your ideal hotel and compare prices from multiple providers." The listing sits at claude.com/marketplace/plugins/trivago.